**Code review: a hand-written continue turn for Claude message threads**

A pull request adds message threads, a Messages API beta that stores a conversation on the server so later requests send only new messages. The author sets the `thread` field directly in Python:

```python
history.extend(new_messages)
reply = client.beta.messages.create(
    model="claude-opus-5-6", max_tokens=4000,
    system=SYSTEM,
    messages=history,
    thread={"type": "continue", "previous_message_id": previous_id},
)
```

The create request elsewhere in the file uses `max_tokens=16000` and `cache_control={"type": "ephemeral"}`.

**Missing beta.** Every request of a thread, not just the first, needs `message-threads-2026-08-12` in `betas`. A cURL client would send it in the `anthropic-beta` header.

**Too much content.** A continue request carries only the messages since the previous response. Pass `new_messages` rather than `history`, and remove `system`. Sending `system` or `tools` on a continue request is a 400.

**Fixed fields drifted.** Repeat the create request's `model`, `max_tokens` and top-level `cache_control` with identical values.

**History written too early.** The first line records the turn before the API has answered, so a failed call leaves unanswered messages in `history`. Move the bookkeeping after the call, and also save the assistant reply and its id.

**No refusal check.** A reply with `stop_reason == "refusal"` should stay out of the history, and its thread should not be continued.

Revised version, inside the send function:

```python
reply = client.beta.messages.create(
    model="claude-opus-5-6", max_tokens=16000, cache_control={"type": "ephemeral"},
    messages=new_messages,
    thread={"type": "continue", "previous_message_id": previous_id},
    betas=["message-threads-2026-08-12"],
)
if reply.stop_reason == "refusal":
    previous_id = None
    return reply
history.extend(new_messages)
history.append({"role": "assistant", "content": reply.content})
previous_id = reply.id
```

After a refusal, the following turn should omit or rephrase the refused messages. Any pending `tool_use` still has to receive its `tool_result`.